**Q: Some days I seem to hit Claude's limit quickly and other days I can go much longer. What decides how fast I run out?**

Usage limits apply to Claude, and the speed at which you reach one varies with how you use it. Anthropic names three factors on claude.com: the model you use, how long your chats are, and how large your files are. That would account for the difference you notice from day to day. A day of brief chats with no big files and a day of long conversations with large documents differ on two of the three factors, and switching to another model changes the third. When a limit arrives at an unexpected time, model choice, chat length and file size are the three things to compare.